Upcoming events feature in two tool names of a cryptocurrency plugin for Claude, `us_equity_upcoming_event_calendar` and `get_upcoming_macro_events`. The same tool list has `trending_crypto_narratives` and `get_crypto_latest_news`, named for narratives and news, plus `get_crypto_marketcap_technical_analysis` and `get_crypto_technical_analysis`, named for technical analysis. The plugin that offers them is CoinMarketCap, listed in the Claude marketplace as a source of real-time crypto market and on-chain data analysis.